Microsoft Foundry has two hostings, and each has its own model list for classifier refusals, the Messages API responses produced when a safety check declines a request. Hosted on Azure, the list stops at Claude Opus 5.5, Claude Opus 5, Claude Sonnet 5.6, Claude Sonnet 5.5 and Claude Haiku 5.5. Hosted on Anthropic, it keeps those five and adds Claude Opus 5.6, Claude Fable 5.2, 5.1 and 5, and Claude Mythos 5.2, 5.1 and 5. Both have the status Available.